**Update Plugin Marketplace (Claude API)**

Update Plugin Marketplace is the Plugins API method at `POST /v1/organizations/plugin_marketplaces/{marketplace_id}`. It sets the default installation setting of a plugin marketplace that belongs to the organization itself. That default is the organization-wide setting given to each Plugin in the marketplace that lacks its own. The method does not work on a member's personal marketplace, and such a request returns 403. Only Claude Enterprise organizations can use the Plugins API; Claude Platform (Claude Console) organizations and organizations with HIPAA readiness enabled cannot.